**What's the ghost icon in Claude, and does it really leave no trace? I'm on a Team plan.**

The ghost icon opens an incognito chat. It sits in the upper right corner when you start a chat outside a project, and it's available on every plan: Free, Pro, Max, Ultra, Team and Enterprise. An incognito chat isn't added to Claude's memory or to your chat history. When you want Claude to start remembering your conversations again, close it.

"No trace" overstates it on your plan, though. For Team and Enterprise accounts, incognito chats still appear in standard data exports, and they're subject to your organization's data retention policies.